Amara heads a data analysis group and wants her team's Slack channel to use a particular Claude model rather than whatever it would otherwise inherit. She asks the operations engineer what kind of value he needs from her.

The engineer manages the channel with `anthropic_beta_claude_tag_slack_channel`, the resource in the public beta Anthropic Terraform provider for a Slack channel set up for Claude Tag. Its string attribute `settings.model` is the model Claude uses. It accepts either of two forms: the identifier of a model, or the name of a model line. In both cases the organization must be entitled to it for Claude Tag, so Amara's pick has to come from what the organization is entitled to.

Null clears the setting. Terraform also clears it when `model` is left out of `settings`, including on the first apply. The channel then inherits its model, and the old value cannot be restored.